**Knowing which agent events already happened**

For a translation agency's job tracker, a Go developer guesses at duplicates after a reconnect by comparing message text, which fails whenever the agent says the same sentence twice.

Events in a Claude Managed Agents session carry an `ID`, and the Go SDK's reconnect pattern deduplicates on it. After opening the live stream, the tracker walks the session's history with the auto-paginating iterator `ListAutoPaging` and stores each ID in a map used as a set:

```go
seenEventIDs := map[string]struct{}{}
history := client.Beta.Sessions.Events.ListAutoPaging(ctx, session.ID, anthropic.BetaSessionEventListParams{})
for history.Next() {
    seenEventIDs[history.Current().ID] = struct{}{}
}
if err := history.Err(); err != nil {
    panic(err)
}
```

`history.Next()` advances the iterator and `history.Current()` returns the event. Once the loop finishes, `history.Err()` is checked before the tracker moves on to live events, which it compares against `seenEventIDs`.